The Connectors API is in beta and offers two scopes for an Enterprise Admin API key. `read:connectors` returns the organization's connectors, what each custom role allows on them, the connector requests that members have made, and blocks. `write:connector_requests` approves and denies those requests and sets and removes blocks. Although the write scope's name mentions only requests, blocks are managed with it as well.